**Sorting an existing codebase into delete, replace and keep**

Before porting a Claude Managed Agents application from the Claude API to the beta on Amazon Bedrock, search the code for the items below and tag each match.

**Tag "delete"**

- Any entry for web search or web fetch in the agent toolset's `configs` (`Configs` in C# and Go). The tools are unavailable, and merely naming one returns a 400 error. Entries that switch a tool off are easy to overlook, and they fail in the same way.
- Code that depends on webhook notifications, session outcomes, GitHub repository resources, fast mode, dynamic workflows, Dreams or credential vaults. None of the seven is available.
- Advisors, and agents of the `multiagent_20261001` type.

**Tag "replace"**

| Found in the code | Replacement on Amazon Bedrock |
| --- | --- |
| Environments API calls | An Amazon Resource Name (ARN) that selects the sandbox |
| Skills API calls | Skill folders in the sandbox or, with AgentCore Runtime, in Amazon S3 |
| Files API calls | Files and folders named by the new session, in the sandbox or, with AgentCore Runtime, in Amazon S3 |
| Scheduled deployments | Amazon EventBridge Scheduler, which starts the sessions |

The sandbox is where the agent's built-in tools run, and Amazon Bedrock AgentCore Runtime is the service that runs them in your AWS account.

**Tag "keep"**

- Multiagent designs of the `coordinator` type, which is the only multiagent type available.
- Logic built on agents, sessions and memory stores, the three resources that the SDK supports on Amazon Bedrock. Check their names on the client, which in Python are `client.beta.agents`, `client.beta.sessions` and `client.beta.memory_stores`.